Session creation for a beekeeping-supply shop's assistant returns a 400 error in production but not in testing. The lead agent declares no outside servers at all. Production, however, uses a `limited` environment.

For such environments, Claude Managed Agents (beta) checks MCP server hosts against the environment's `allowed_hosts` when a session is created. The check covers the session's agent and every agent listed in `subagents.predefined_agents` or `workflows.predefined_agents`. In this shop, a listed stock-checking helper declares a server whose host is missing, and that is enough to fail the request.

There are two ways forward. Go through the MCP servers of the lead and all listed agents and add each host to `allowed_hosts`. Or set `allow_mcp_servers` to `true` in the environment's networking, which turns the check off. Both agent lists come with the `multiagent_20261001` type, which Amazon Bedrock doesn't provide.